Oleksandr has taught his MCP server to track long test runs in the background, but connecting clients have no way to learn this short of trying a request and watching what happens. The Model Context Protocol proposal SEP-1686 (Tasks, created 2025-10-20) settles this at connection time. Any server or client that supports task-augmented requests, meaning requests wrapped in a pollable task, MUST declare a `tasks` capability during initialization. The capability is organized by request category, and boolean properties inside it indicate which specific request types accept task augmentation. Oleksandr's server would declare it while initializing and mark the request types that it handles as tasks; a client that supports such requests has the same duty. SEP-1686 preserves the experimental `2025-11-25` design, without protocol changes made after finalization.